Two agents asked for independent judgments in a Claude Managed Agents (beta) session can still come across one another's files. Separate threads give them separate conversation histories, while the container and its files are common to every thread in the run. For that reason, check the prompts in the agent's dynamic workflow for wording that keeps each judging agent out of the files the others write.